A person tells a collaborator what they want, judges the result that returns, and then refines. That cycle of describing, evaluating and refining can occur with an AI system or with a human such as an editor. In Anthropic's 4D Framework (the AI Fluency Framework), it is called the inner loop, and the two competencies behind it are Description and Discernment.